# Choosing how to run the Accounting Email Listener

The Accounting Email Listener, a Python script in the email-agent demo of anthropics/claude-agent-sdk-demos that labels accounting mail in Gmail as 'finance', has two operating modes. You pick one by editing `main()` in `accounting_email_listener.py`:

```python
# For continuous monitoring (default):
listener.run_continuous(check_interval_minutes=5)

# For single run:
# listener.run_once()
```

**You want it always watching.** Keep continuous mode, the default, which checks every 5 minutes. If that pace doesn't suit you, change the `check_interval_minutes` argument; `listener.run_continuous(check_interval_minutes=10)` checks every 10 minutes.

**You want it watching in the background, with output in a file.** Use nohup, which here writes the output to `listener.log`:

```bash
nohup python accounting_email_listener.py > listener.log 2>&1 &
```

**You want it in a detachable terminal session.** Use screen, then press Ctrl+A followed by D to detach:

```bash
screen -S email-listener
python accounting_email_listener.py
```

**You only need periodic checks.** Switch to single run mode, in which `listener.run_once()` runs one pass and exits. That behavior is what makes it the mode for cron jobs. Open the crontab with `crontab -e` and add a line that changes into the email-agent directory and starts the script. The schedule `0 * * * *` runs it hourly; replace the example path with your own directory:

```bash
0 * * * * cd /Users/thariq/code/sdk-demos/email-agent && /usr/bin/python3 accounting_email_listener.py
```